Drawing too soon after starting camera mode in a Zoom App fails silently. The cause is a startup delay: this mode of the Zoom Apps SDK Layers API relies on the Chromium Embedded Framework (CEF), which needs time to initialize. The Zoom plugin, in Anthropic's knowledge-work-plugins repository, describes the problem under the heading "CEF Race Condition (Critical)". In its quick start, the draw calls are held back until CEF is up by registering them in a listener for `onRenderedAppOpened`.

```javascript
zoomSdk.addEventListener('onRenderedAppOpened', async () => {
  await zoomSdk.drawWebView({
    x: 0, y: 0,
    width: rtWidth, height: rtHeight, // virtual camera frame size
    zIndex: 3
  });
});
```